**The not-scannable warning is an estimate**

`marketplace_sync_plugin_not_scannable` appears among the warnings of a marketplace validation report in the Plugins API for Claude Enterprise. It expresses validation's estimate that a plugin's files are too repetitive for the content scan; it is not a scan result. The report includes it whether or not the organization scans plugins. The reverse inference fails too: a scan can end `errored` for a plugin that never received this warning.